Thirty seconds is how long a reader should need to grasp the essential story of a metrics review, so the summary has to stay tight. Alongside that limit, Claude is told to lay out the metric scorecard in tables and to use clear status indicators. These output format instructions come from the metrics-review skill, which Anthropic includes in its product-management plugin.